Lesson-plan drafts at an online music school come from Claude in Microsoft Foundry. A new developer remembers that her previous employer had Anthropic discard prompts and replies once each call finished, and she asks whether the school's deployment can work that way too.

The arrangement she remembers is legacy zero data retention (Legacy ZDR), in which Anthropic does not store customer prompts or responses at rest after the API response is returned, except where needed to comply with law or combat misuse. Anthropic is the data processor for Claude in Microsoft Foundry, and Legacy ZDR is available there under three conditions: the customer must be eligible, must request it, and must receive Anthropic's approval. The school therefore has to ask for it, and the developer should not treat the deployment as covered until Anthropic has approved the request.